A clickable badge below Claude Code's input box can open an editor or a workspace app as well as a web page. Besides `http` and `https`, the accepted schemes are `figma`, `notion`, `linear`, `slack`, `idea`, `jetbrains`, `zed`, `windsurf`, `cursor`, `vscode`, and `vscode-insiders`, and no other scheme is allowed. Length is capped too: once the built URL exceeds 2048 characters, Claude Code drops it. Both checks apply to the links produced from the `url` templates in `footerLinksRegexes`, a key for user or managed settings.